Chats from the closed standalone Claude Science app sit in `operon-cli.db` files under `~/.claude-science/orgs`, and possibly in the `data_dir` named in `~/.claude-science/config.toml`. To get them out as Markdown without touching the originals, someone allowed to use Claude Code with those chats can have it read copies of the files, using the built-in `winsqlite3.dll` on Windows. With the app fully quit, paste this prompt into Claude Code on the same machine:

```text
Export all my Claude Science app chats from the operon-cli.db files in ~/.claude-science/orgs, and in the data_dir of ~/.claude-science/config.toml if it has one, to Markdown in a new folder, and copy my saved files there under the names they have in the app, if my disk has room for them. Work from copies, including any -wal files, and don't change the originals. On Windows, you can read them with the built-in winsqlite3.dll.
```